`requestOptions.facetBucketSize` is an integer on Glean `/rest/api/v1/search` requests that sets the maximum number of facet buckets to return. Real Glean, as opposed to a Glean-compatible backend, requires it. For that reason the API reference of the enterprise-search skill in anthropics/claude-tag-plugins says to always include the field. It is harmless on backends that ignore facets.

```json
{"query": "vacation policy", "pageSize": 5, "requestOptions": {"facetBucketSize": 10}}
```